**Same size out as in: nothing to resize (Python)**

A 1920×1080 screenshot can go to a high-resolution-tier Claude model as it is, while a standard-tier model needs 1456×819. Getting the right answer starts with looking up your model's tier and supplying its edge and visual token limits: 2,576 px and 4,784 tokens for high-resolution, 1,568 of each for standard. Anthropic's reference `resized_size` assumes the standard pair unless told otherwise, and hands back unchanged dimensions for an image that fits.

```python
import math

def count_image_tokens(width, height):
    return math.ceil(width / 28) * math.ceil(height / 28)

def resized_size(width, height, max_edge=1568, max_tokens=1568):
    def fits(w, h):
        return (
            math.ceil(w / 28) * 28 <= max_edge
            and math.ceil(h / 28) * 28 <= max_edge
            and count_image_tokens(w, h) <= max_tokens
        )

    if fits(width, height):
        return (width, height)
    if height > width:
        resized_h, resized_w = resized_size(height, width, max_edge, max_tokens)
        return (resized_w, resized_h)

    aspect_ratio = width / height
    lo, hi = 1, width
    while lo + 1 < hi:
        mid = (lo + hi) // 2
        if fits(mid, max(round(mid / aspect_ratio), 1)):
            lo = mid
        else:
            hi = mid
    return (lo, max(round(lo / aspect_ratio), 1))

print(resized_size(1920, 1080))  # (1456, 819)
print(resized_size(1920, 1080, max_edge=2576, max_tokens=4784))  # (1920, 1080)
```